The GrowSurf plugin for Claude has a group of tools that deal with the participants and referrals of a GrowSurf referral or affiliate program. The Claude marketplace listing shows these five:

```
growsurf_add_participant
growsurf_bulk_delete_participants
growsurf_email_participant
growsurf_create_mobile_participant_token
growsurf_cancel_delayed_referral
```

Four of the names concern participants, and the last concerns cancelling a delayed referral.